After connecting GitHub on claude.ai/code, some Team and Enterprise users are shown a form titled **Create your first cloud environment**. Leave the prefilled name and network access as they are and click **Create & finish**. In other Team and Enterprise organizations this is handled for you, and on Pro, Max, and Ultra it is automatic. The result is a saved configuration that decides Claude's network access and what runs at session start for Claude Code cloud sessions: the cloud environment named **Default**.